Editors at a travel-guide publisher need an admin panel with two tabs. One adds, views, changes, and removes the style packages that Claude uses; the other handles each package's successive revisions. The developer wants exact request and response schemas before writing either tab.

These packages are custom Agent Skills, folders of instructions, scripts, and resources uploaded through the Skills API. The Claude API documents their management in two separate references. The Skill management API reference covers CRUD operations (create, read, update, delete) for Skills, which matches the first tab. The Skill versions API reference covers version management, which matches the second. Complete request and response schemas and all parameters are found in those two references. Using a Skill in a conversation is a different call: a Messages API request with the `container` parameter and the code execution tool.